A lawyer can hand Claude a task that runs for minutes or even hours, then review the result after it finishes. During that time Claude may read and write documents on the local machine, call connected services such as Box, iManage, Microsoft 365 and NetDocuments, and coordinate steps across them. The product that supports this kind of multi-step matter work is Claude Cowork, Anthropic's desktop application, as presented in its guide to Claude for the legal industry.